With many products at risk at once, Anthropic's StockPilot inventory workshop gives Claude a fixed order of work. A product with `on_hand = 0` at any warehouse is always handled first. Next are those where `days_of_cover < lead_time_days`, which would run out before a purchase order arrives and call for expediting or a transfer. After them come high-velocity items (top-100 sellers under their reorder point), then all remaining items under their reorder point. Products merely trending toward reorder get a note and no action. Inside a tier, the fewest days of cover goes first. The reorder-policy skill defines these five tiers.